# How to set up a Claude Managed Agents agent once and start a session on each run (Python)

Claude Managed Agents (beta) requires an agent, which is a stored and versioned configuration, to exist before any session can reference it. The Python SDK adds the `managed-agents-2026-04-01` beta header automatically on `client.beta.agents.*` and `client.beta.sessions.*` calls. The fragments below show only the arguments relevant to this flow, and uppercase names are your own values.

**1. Create the agent in a setup script.** This call corresponds to `POST /v1/agents`. The fields `model`, `system`, `tools`, `mcp_servers` and `skills` all belong to the agent.

```python
agent = client.beta.agents.create(
    model=MODEL,
    system=SYSTEM_PROMPT,
    tools=TOOLS,
)
```

If a separate script doesn't suit the project, wrap the call in an `if agent_id is None:` guard.

**2. Persist what comes back.** Save both `agent.id` and `agent.version`. A config file, an environment variable or a secrets manager can hold the ID.

**3. Load the ID and create a session on every run.** This is `POST /v1/sessions`, and its `agent` field accepts two forms. A plain string such as `"agent_abc123"` resolves to the agent's latest version:

```python
session = client.beta.sessions.create(agent=agent_id)
```

An object names the exact version to use:

```python
session = client.beta.sessions.create(
    agent={"type": "agent", "id": agent_id, "version": agent_version},
)
```

The object form needs the version as well as the ID, which is where the `agent.version` saved in step 2 is used. Steps 1 and 2 happen once, and step 3 repeats for each run against the same agent.